**How to Start a Zoom Video SDK Web Session with npm**

These steps follow the `build-zoom-video-sdk-app` skill in the partner-built Zoom plugin of Anthropic's knowledge-work-plugins repository, for a project that uses a bundler such as Vite or Webpack.

1. Gather the prerequisites. The skill lists Zoom Video SDK credentials from the Zoom Marketplace, an SDK Key and Secret, and a web development environment.
2. Sort out authentication. For help with OAuth or signatures, the skill points to the `zoom-oauth` skill.
3. Add pre-join diagnostics if needed. On the web, the skill suggests using `probe-sdk` before the Video SDK `join()` call to reduce first-minute failures.
4. Import the npm package and make the calls in order.

```javascript
import ZoomVideo from '@zoom/videosdk';

const client = ZoomVideo.createClient();
await client.init('en-US', 'Global', { patchJsMedia: true });
await client.join(topic, signature, userName, password);

// IMPORTANT: getMediaStream() ONLY works AFTER join()
const stream = client.getMediaStream();
await stream.startVideo();
await stream.startAudio();
```

The sequence in this code is the SDK's lifecycle: create the client, initialize it, join the session, get the media stream, and then start video and audio. The skill calls this lifecycle strict and warns that breaking it causes silent failures. A common mistake it highlights is calling `client.getMediaStream()` before `client.join()`, which returns undefined without an error.

If something goes wrong, the skill recommends its 5-Minute Runbook, the file RUNBOOK.md, before any deep debugging.